**My build tool needs about 40 minutes. Using Anthropic's Python async-tools example, the agent quit after 30 without the result. Why?**

It most likely hit the idle limit. With async tools on the Messages API, Claude may end its turn while a call is still running. The application then waits up to an idle limit for a running call to finish, sends any late results as a `user` message, and exits if there are none. The example sets:

```python
MAX_WAIT_SECONDS = 600
MAX_IDLE_SECONDS = 1800
```

1800 seconds is 30 minutes, less than your build takes. Set `MAX_IDLE_SECONDS` longer than your slowest tool. Changing `MAX_WAIT_SECONDS` won't fix it, since that separate 600-second value caps a single hold on Claude's `wait` call.